**Q: Minimum arguments for `anthropic_beta_bedrock_memory`? And what's optional?**

Three arguments are required, and all three are strings. In the Anthropic Terraform provider, this resource manages a text document at a path inside a memory store, so you supply `content` (the text), `memory_store_id` (the store to create it in) and `path` (where it sits in that store).

Two arguments are optional. `betas` is a list of strings to send in the `anthropic-beta` header, and `precondition` is a condition that the memory must meet for an update to apply. The remaining attributes of `anthropic_beta_bedrock_memory`, such as `id`, `content_sha256` and `memory_version_id`, are read-only.